**Modern-only MCP client against a legacy server**

In the Model Context Protocol (MCP), a modern-only client uses per-request `_meta` (revision `2026-07-28` and later) and does not support the older handshake. A legacy server runs revision `2025-11-25` or earlier and establishes a session with `initialize`. This combination fails, and the failure can take three forms. The legacy server may reject the request with an implementation-defined error, it may stay silent, or it may even process an era-ambiguous method under legacy semantics.